**I've never opened Claude Cowork before. What do I do first?**

Austin Lau, growth marketing lead at Anthropic, laid out five steps for a first 10 minutes with Claude Cowork in a June 2026 article. First, open the Claude desktop app and switch to the Claude Cowork tab. Second, give Claude something to work with, such as files, a folder or a connected app. Third, tell Claude the outcome you want. Fourth, start with a real task you know well. Fifth, make Claude ask you questions before it starts. Claude Cowork is meant for delegating work that ends in a deliverable, such as a doc, a deck or a spreadsheet, and Lau says you don't need to know how to code to use it.